Does reissuing an MCP tunnel's server certificate on Claude Platform require a request to the Claude API? It does not. The CA generated earlier by `setup init` is kept in storage, and that stored CA is what signs the fresh server certificate, so no API is contacted along the way. The setup component's command for this job is `setup renew-cert`. MCP tunnels on Claude Platform are a research preview feature.